**Decision guide: prompt caching variables in Claude Code**

Claude Code's prompt cache has a TTL (time to live) that defaults to 5 minutes. Environment variables let you turn caching off or change that TTL. Work through these questions.

**Do you want no caching at all?** Set `DISABLE_PROMPT_CACHING=1`. It covers every model and wins over the per-model settings.

**Do you want caching off for one model only?** Set the matching variable to `1`:

| Variable | Scope |
|---|---|
| `DISABLE_PROMPT_CACHING_FABLE` | Fable models |
| `DISABLE_PROMPT_CACHING_HAIKU` | the default Haiku model, wherever it runs |
| `DISABLE_PROMPT_CACHING_OPUS` | the default Opus model |
| `DISABLE_PROMPT_CACHING_SONNET` | the default Sonnet model |

**Do you want a longer TTL, and how do you access Claude?**

- *API key, Amazon Bedrock, Google Cloud's Agent Platform, Microsoft Foundry or Claude Platform on AWS:* set `ENABLE_PROMPT_CACHING_1H=1` to request 1 hour. The variable is intended for these users.
- *Subscription, within included usage:* do nothing for the main conversation, since Claude Code already requests the 1-hour TTL there.
- *Subscription, drawing on usage credits:* set `ENABLE_PROMPT_CACHING_1H=1` if you want to keep the 1-hour TTL.

Weigh the cost before opting in, because 1-hour cache writes are billed at a higher rate.

**Do you need one TTL for the main conversation and another for everything else?** Use `CLAUDE_CODE_PROMPT_CACHE_TTL` for the main conversation and `CLAUDE_CODE_SUBAGENT_PROMPT_CACHE_TTL` for requests outside it. When these are set alongside `ENABLE_PROMPT_CACHING_1H`, they take precedence.